**Sonnet only, please. Which versions can auto-summarize long chats across the Foundry options and Google-managed Google Cloud?**

Three Sonnet versions cover all of them: Claude Sonnet 5.6, Claude Sonnet 5.5 and Claude Sonnet 5. Each is listed for threshold compaction on Microsoft Foundry (hosted on Anthropic), Microsoft Foundry (hosted on Azure) and Claude Models on Google Cloud (Google managed).

Claude Sonnet 4.6 is the exception. It appears for the Anthropic-hosted Foundry variant and for the Google-managed offering, but the Azure-hosted variant does not list it. Threshold compaction is the name of the auto-summarizing feature: in beta on the Messages API, it replaces older context with a summary when input tokens reach a threshold, 150,000 by default.